**The later upload of project memory in Claude Desktop 7.37095.0**

The later upload is an option Anthropic can turn on for an organization that has memory migration to Claude Enterprise. It covers migrated projects that moved to a user's Claude account, under **Chat and Cowork unified**, while the user's Claude Enterprise memory setting was off. Such projects move without their memory, which remains in Claude Enterprise on the computer. With the option on, Claude Desktop 7.37095.0 or later adds the memory to the account's project once memory is on for the user. It adds nothing if the project was shared or archived since moving, or if the organization is HIPAA-ready.